Once a SPIRE trust domain's discovery URL is registered with Anthropic as a federation issuer, and a federation rule matches a workload's SPIFFE ID (its stable identity URI), the remaining work happens at runtime. The workload asks the SPIFFE Workload API for a JWT-SVID when it needs one and receives a regular signed JSON Web Token. To complete Workload Identity Federation for the Claude API, it then hands that token to Anthropic's token-exchange endpoint.